Three billing endpoints in Zoom Commerce share a single OAuth scope. One returns the details of a specific invoice for a distributor or reseller, another returns all billing documents for a distributor or reseller, and the third returns the PDF that matches a billing document ID. According to the granular scopes reference `granular-scopes.md`, which the Zoom plugin in Anthropic's knowledge-work-plugins repository includes, that shared scope is `zoom_commerce:read:billing_documents:admin`.